**Q: I want to rebind keys inside Claude Code's menus and viewers, not the chat box. What are those contexts called?**

In `~/.claude/keybindings.json`, a block's `context` names where its keys apply. Claude Code's contexts for menus, dialogs and views include:

- `Settings`: settings menu
- `Tabs`: tab navigation components
- `Help`: help menu
- `ThemePicker`: theme picker dialog
- `Attachments`: image attachment navigation in select dialogs
- `Footer`: footer indicators for tasks, teams, diff and artifacts
- `MessageSelector`: message selection in the rewind and summarize dialog
- `DiffDialog`: diff viewer navigation
- `DiffPanel`: the open diff panel
- `ModelPicker`: model picker effort level
- `EffortSlider`: the slider that `/effort` opens
- `Select`: generic select/list components
- `Plugin`: plugin dialog (browse, discover, manage)
- `Agents`: agent view (`claude agents`)
- `Scroll`: conversation scrolling and text selection in fullscreen mode